**An MCP connector vanished from our organization last week and nobody remembers removing it. Is there a record anywhere?**

Check the Compliance API activity feed for `mcp_server_deleted`. This activity, whose object is `McpServerDeleted`, is recorded when an MCP server is removed from the organization. It includes `mcp_server_id` and `mcp_server_name`, so you can match the record to the missing connector by ID or by name, and it has an `actor` field plus an optional `created_at`. A filtered request narrows the list to removals:

```
GET /v1/compliance/activities?activity_types[]=mcp_server_deleted
```

A page can hold fewer than `limit` activities while more remain, so continue until `has_more` is `false`.